**What to gather before opening the directory portal**

Two links, a contact and an image are needed for any connector submitted to Claude's Connectors Directory: one URL for the documentation, one URL for the privacy policy, a support contact, and an icon. If the remote server surfaces interactive UI, which makes it an MCP App, the author prepares carousel screenshots too. On the pre-submission checklist for connectors, this set is called the listing materials.